The Zoom plugin's `setup-zoom-webhooks` skill, found in anthropics/knowledge-work-plugins, lists three prerequisites for receiving Zoom webhooks. The first is a Zoom app with Event Subscriptions enabled. The second is an HTTPS endpoint to receive the webhooks. The third is a webhook secret token, which is used for verification. For help with authentication, the skill refers the reader to the `zoom-oauth` skill, which handles OAuth setup.